# How far a Claude Tag connector reaches inside a tool

In Claude Tag, a connector gives Claude its own credential for an outside tool so that it can act in that tool from Slack channels. Admins sometimes look for a picker that selects which wiki pages, folders, or projects Claude may open. No such setting exists on a connector. Whatever the connected account can access in the tool, Claude can access too, so the place to draw the boundary is the account.

The method depends on the kind of tool. With Confluence or another wiki, the service account gets read access to only the spaces or pages Claude should see. With Google Drive, only the relevant folders are shared with the dedicated Google account. With project or ticket trackers, the service account is added to only the projects it needs.

A credential can also carry host, path, and method restrictions, and these are easy to mistake for data filters. They decide which API endpoints Claude can call. They do not decide which records come back from an endpoint that is allowed. For that reason they belong alongside account-level scoping and cannot replace it.

A narrowed account settles what Claude can see, but where the credential can be used is a separate question. For a shared or external Slack channel, an admin puts the narrowed credential in a bundle of its own and adds only that channel under the bundle's **Where it applies** setting. The credential is then unavailable everywhere else. Creating connectors and bundles takes the **Owner** role or the **Claude Tag Admin** permission in the Claude organization.